Highly complex charts are a case where Claude benefits from listing what it sees before it answers. The gain resembles what traditional chain-of-thought prompting delivers, where a model reasons step by step ahead of its conclusion. A Claude Cookbook recipe from March 3, 2024, written with `claude-sonnet-5-5` as the model in its code, gives the wording to include in the text sent with the chart's PDF: "First describe every data point you see in the document". The tip is aimed specifically at charts and graphs that are extremely complicated.